**Q: Agent Battle says "bot is not connected to the relay". That usually clears up by itself, right? And what if something else breaks?**

Right. In Anthropic's Agent Battle workshop, that message means your bot lost its connection to the event server, and it reconnects automatically within seconds. Run `./setup.sh --restart` only if the problem persists.

A different error, "Cannot GET /view", means a stale bot from an earlier clone is holding port 8088. Either `./setup.sh --restart` or the `/cwc-fix` command resolves it.

For breakage in general, type `/cwc-fix` in Claude Code. The README's "blunt instrument" alternative restarts setup and deletes `.agent_cache.json`:

```bash
./setup.sh --restart && rm -f .agent_cache.json
```